Returning a plain string from a tool, such as a sentence that reports what the tool found, takes a small object in version 2026-07-28 of the Model Context Protocol (MCP). The server adds the object to the result's `content` field, which holds unstructured output. The string goes under the key `text`, and `"type": "text"` identifies the object as text content.

```json
{
  "content": [
    { "type": "text", "text": "Tool result text" }
  ]
}
```